**When Tab can't reach the view covering a doc's text**

A keyboard user in Claude Docs may open a view that lands on top of the doc's text and then find that Tab, pressed from the doc's toolbar, doesn't move into it. This happens when the artifact panel holding the doc lacks the width to place the view next to the text. Claude Docs doesn't yet support tabbing there from the toolbar, and the view in question is version history.